A product manager considering a move into home energy storage has two questions: how big and crowded is the field, and which new inventions might upend it? Two parts of the Trend Analysis Framework in the `/market-trends` command, from the research-agent demo in anthropics/claude-agent-sdk-demos, match those questions. Part 1, Current State of the Market, asks for market size and growth rate, key players and market share, and recent significant events. Part 3, Technology Trends, asks for new technologies entering the market, technology adoption curves, and disruption potential. The first describes the market as it stands, and the second looks at what is arriving and how quickly it is taken up. She would run `/market-trends home energy storage`, and the prompt asks for both parts along with the framework's other five.